Picture a user reading an approval prompt for a custom tool call in a Claude Managed Agents session when an interrupt arrives and closes that call. The user then approves. With the simple synchronous Python loop built on `client.beta.sessions.events.stream(session.id)`, the tool still runs, although its call is already closed. The same holds for any interrupt that lands before the tool starts. A Python client that must avoid this uses the reference custom tool loop, the async pattern that tracks each call's state from the session's own events.